To keep cache hits when an agent's turn on the Claude API grows very long, never let the gap between a marker and the previous turn's last cached block exceed 20 positions. A breakpoint looks back only that far, and beyond it the request misses without warning. Either move the `cache_control` marker to a block inside that distance, or drop in additional markers at intervals of about 15 positions. These additional markers are called intermediate breakpoints.